# Troubleshooting: chats, tasks, or settings are missing in Claude Desktop on 3P (Windows)

**Symptom.** A Windows user of Claude Desktop on third-party (3P) opens the app and earlier chats, tasks, or settings are gone, or an administrator finds nothing at `%LOCALAPPDATA%\Claude-3p\`.

**First, don't uninstall or reset the MSIX package.** With the MSIX installer, data can sit under `%LOCALAPPDATA%\Packages\Claude_pzs8sxrjxfjjc\LocalCache\`, and an uninstall or reset can delete it. Back it up first. Data at `%LOCALAPPDATA%\Claude-3p\`, including sign-ins, survives both operations.

**Cause 1: an in-place upgrade from Windows 10 to Windows 11.** After the upgrade, the MSIX-installed app uses `%LOCALAPPDATA%\Claude-3p\` and doesn't read the package's `LocalCache\Local\Claude-3p\` folder. Data from before the upgrade can still be in that folder, so look there.

**Cause 2: the device runs a Windows version before Windows 11 (build 22000).** The application-data directory itself can be `LocalCache\Local\Claude-3p\`. Claude Desktop 7.37095.0 or later creates `%LOCALAPPDATA%\Claude-3p\` for a user who has no data yet on Windows 10 version 21H2 or later and on Windows Server 2022. The exceptions are the Microsoft Store package and endpoint security software that blocks the program that creates the directory. Data already in the `Packages` folder stays there.

**Cause 3: an update from a version earlier than 1.5186.0.** Those versions stored data under `%APPDATA%\Claude-3p\`. On first launch after the update, the app moves the directory to `%LOCALAPPDATA%` automatically, unless `%LOCALAPPDATA%\Claude-3p\` already exists. On MSIX installs, data from those versions can also remain in `LocalCache\Roaming\Claude-3p\`. If a backup job or endpoint policy reports an empty folder, check whether it still references `%APPDATA%\Claude-3p\` and update it.